**Troubleshooting: Claude Code refuses a marketplace that appears to be on the allowlist**

*Symptom:* your organization sets `strictKnownMarketplaces`, the managed allowlist of plugin marketplace sources, and the repository is listed, yet Claude Code blocks a user from adding it.

**Cause 1: an optional field differs.** Claude Code permits an addition only when the marketplace source matches an entry exactly. The exceptions are owner-wildcard `github` entries and the regex-matched `hostPattern` and `pathPattern` entries. For `github` and `git` sources, the `repo` or `url` must be identical. The `ref` must be identical or undefined on both sides, and the same holds for `path`. The first source below therefore differs from each of the other two:

* `{ "source": "github", "repo": "acme-corp/plugins" }`
* `{ "source": "github", "repo": "acme-corp/plugins", "ref": "main" }`
* `{ "source": "github", "repo": "acme-corp/plugins", "path": ".claude-plugin/marketplace.json" }`

**Cause 2: the entry is an owner wildcard and the user supplied a git URL.** An owner wildcard such as `"acme-corp/*"` (v2.1.223 or later) covers all of an owner's repositories, but the allowlist matches it only against the `owner/repo` form.

**Cause 3: the owner's capitalization differs.** Allowlist wildcards compare the owner case-sensitively.

**Cause 4: the wildcard and the source disagree about `ref`.** A wildcard entry with a `ref` matches only that exact ref, and one without a `ref` matches only sources that leave it unspecified.

Behavior seen in `blockedMarketplaces` is a poor guide to the allowlist. A blocklist wildcard is case-insensitive on the owner, matches any spelling including git URLs that resolve to the same github.com repository, and blocks every ref when it names none.